`null` acts as a reset in an `agents.update()` that merges into a stored `multiagent_20261001` block in Claude Managed Agents (beta). The key sent as `null` returns to its default, along with every key nested inside it. Lists behave differently from merged objects: a `predefined_agents` list in the request replaces the stored one. The JSON below resets `workflows`, whose default is enabled, and everything within it:

```json
{
  "multiagent": {
    "type": "multiagent_20261001",
    "workflows": null
  }
}
```